# Worked example: attributing a workspace's Managed Agents usage

Priya, an administrator, wants to know where the usage in one workspace comes from. Her team runs sessions on Claude Managed Agents (beta).

She begins with the Cost page (`platform.claude.com/spending/cost`) and the Usage page (`platform.claude.com/spending/api-usage`) in the Claude Console, because the organization totals on both include session usage. On the Usage page she switches **Group by** to **Agent** and sees token usage for each agent.

Next she changes **Group by** to **API key**. One entry is labeled **Managed Agents**. That label marks the usage of an Anthropic-managed service account, and the page's **Account** filter offers the same account by its `svac_...` ID.

Priya looks for the ID among the service accounts that her team created and finds nothing. A call to the Admin API's service account endpoints doesn't return it either. Both results are normal: Anthropic creates one such account per workspace where sessions run, and it appears in neither place.

To attribute usage to teammates, she pulls the usage report from the legacy Usage and Cost API, which includes session usage, and groups it by `account_id`. That field holds the ID of the member who started the session. It covers two of her three cases:

| Case | Reported under |
| --- | --- |
| Marco starts a session in the Console | Marco's `account_id` |
| Dana uses a personal key scoped to a single workspace | Dana's `account_id` |
| A backend job uses a workspace key | The `svac_...` ID, in `service_account_id` |

Grouping by `service_account_id` attributes the backend job's usage, for which `account_id` is `null`.